Sessions in an environment you host are not subject to any Claude Tag allow or block rule if their requests go straight to the network. Those rules, called domain entries and kept in a Bundle, apply only to requests routed through Agent Proxy. Getting them enforced in your own environment therefore means sending session traffic through such a proxy, and a self-hosted Agent Proxy that you operate qualifies. Entries are created with the beta Claude Tag API, which only Claude Enterprise organizations can use.